Priya manages a fleet of Mac and Windows laptops and wants to confirm that the `claude` executable a colleague copied onto a shared drive really came from Anthropic. Claude Code offers two layers for this. Each release has a signed manifest of checksums, and individual binaries also carry platform-native code signatures where the platform supports them.

On macOS, the Claude Code binary is signed by "Anthropic PBC" and notarized by Apple. She checks it from the folder holding the file:

```bash
codesign --verify --verbose ./claude
```

On Windows, the signer name is written "Anthropic, PBC", with a comma. The check runs in PowerShell:

```powershell
Get-AuthenticodeSignature .\claude.exe
```

These platform checks come in addition to the manifest signature. Linux binaries of Claude Code are not individually code-signed, so neither command has a Linux counterpart.